The Shares resource has a single endpoint in the Claude Enterprise Plugins API, `GET /v1/organizations/plugins/{plugin_id}/shares`, and it only reads. A share is the access that a member gives others to a plugin the member owns. No call in this API creates, edits or revokes one. What the list returns is also conditional: a share that appears there gives access only while that kind of sharing is turned on for the organization in claude.ai.